Dana maintains an internal device inventory for an engineering consultancy. It shows when each employee's device was registered to confirm their identity in Claude and when it was removed, but it has no entry for the moment a device's key gets replaced.

Anthropic's Compliance API records that moment separately. A trusted device can be used to confirm a user's identity for sensitive actions, and when its identity-verification credential is rotated to a new key, the activity feed gains a `trusted_device_credential_rotated` activity.

```
GET /v1/compliance/activities?activity_types[]=trusted_device_credential_rotated
```

The activity's `trusted_device_id` field, a string such as "tdev_...", identifies the device whose credential was rotated. The `trusted_device_enrolled` activity also names its device in a `trusted_device_id` field, so Dana can attach the rotation to the matching row of her inventory.